`"disable_parallel_tool_use": true` yields exactly one tool call only when the Claude API `tool_choice` that holds it also forces a call, through type `any` or `tool`:

```json
{"type": "any", "disable_parallel_tool_use": true}
```

Claude Fable 5 and Claude Opus 5 accept the forcing types. Claude Fable 5.1 and 5.2, Mythos 5.1 and 5.2, Opus 5.5 and 5.6, and Sonnet 5.5 and 5.6 reject them with a 400, which removes the exactly-one combination. On those models the flag goes with `auto` and means at most one call, so a response may contain none.